`max_iterations` is an optional field on the `user.define_outcome` event in Claude Managed Agents (beta). It limits the iterations an agent gets while working toward an outcome, the end result that a grader scores against a rubric. The default is 3 and the maximum is 20. This Python event, where `RUBRIC` is the markdown criteria, sets it to 5:

```python
event = {
    "type": "user.define_outcome",
    "description": "Build a DCF model for Costco in .xlsx",
    "rubric": {"type": "text", "content": RUBRIC},
    "max_iterations": 5,
}
```